**Pull request description: source links for the staff handbook assistant (Claude API citations)**

*Summary.* This change enables citations, the Messages API feature that returns the passages behind Claude's claims, for our PDF policies and our meeting transcripts. Transcripts are sent as custom content documents, meaning we supply the content blocks and the API chunks them no further.

*Link building.* The two formats count differently, so the link builder has two branches.

- PDF citations give a page range counted from 1, unlike every other citation location, and the end page is exclusive. A range of 3 to 4 therefore displays as "page 3".
- Transcript citations give content block indices counted from 0 into the `content` list we provided for that document. The end is exclusive here too, so 2 to 5 highlights the third, fourth and fifth blocks.

*Metadata.* We previously packed department, owner and revision into `title`, which has a length limit. They now travel in `context` as stringified JSON (Python):

```python
"title": "Travel Policy",
"context": json.dumps({"department": "Finance", "revision": 4}),
"citations": {"enabled": True},
```

Both fields are optional and both reach the model, but Claude cites only text inside a document's `source` content. Reviewers should not expect a link that points to the revision number. Any fact that staff need to verify by citation has to appear in the document text itself.

*Token impact.* Expect a slight increase in input tokens, which comes from system prompt additions and document chunking. The feature is very efficient with output tokens.

*Unaffected plans.* Our token counting calls and the proposed batch processing job can stay, because both work with citations, as does prompt caching. Structured outputs cannot be added to these requests.